**Inherited effort settings need retesting**

An application that switches to Claude Opus 5 may keep the effort value chosen for its previous model. That value, which determines how much the model thinks, was tuned for a different model. On Claude Opus 5, `low` and `medium` deliver strong quality with a fraction of the tokens and latency of higher levels. The recommended step is to test the levels again on your own evals, which is called re-running an effort sweep.